**Is Tines something I can add to Claude, or is it only a standalone product?**

You can add it. Tines appears as a plugin in the Claude marketplace on claude.com, at https://claude.com/marketplace/plugins/tines. The listing carries the tagline "Securely deploy servers in a matter of seconds in Tines" and offers an "Add to Claude" option, a link that opens in a new tab. The servers in that tagline are custom MCP servers, which the same listing says you build securely in Tines. The claim about deploying in a matter of seconds is the listing's own wording.